**`tools.memory_toolset_20261030.configs`**

`configs` is a read-only Attributes List inside the memory toolset of the `anthropic_beta_bedrock_agent` data source, which reads a Managed Agents agent on Amazon Bedrock in the Anthropic Terraform provider (public beta). The provider's schema describes it as "The entries the request sent, in its order. Empty if it sent none." The list therefore keeps the ordering of the request, and a request without entries leaves it with zero elements.

```text
tools.memory_toolset_20261030.configs
```